A data scientist at a streaming company, Noor, builds a number predicting how likely each subscriber is to cancel. She collects nothing new and tells product counsel that it is only arithmetic. The use-case-triage skill in the privacy-legal plugin of Anthropic's claude-for-legal repository disagrees: inferred data and derived attributes count. When an activity generates inferred data about individuals, such as a behavioral score or a predicted preference, the skill tells Claude to treat the inferred attribute as personal data for triage purposes. Triage here means deciding whether the activity needs a Privacy Impact Assessment, needs a mandatory GDPR assessment, can proceed, or must stop. The skill warns: Don't let "we're just computing a score" obscure what the score represents. Counsel would describe Noor's score and what it says about each subscriber to `/privacy-legal:use-case-triage`, then review the draft classification before deciding.